After publishing a new version of a custom Agent Skill, you can make Claude Messages API requests run exactly that version. The create-version response carries its ID, and the List Skill Versions API is the other place to find it. Treat the ID as a string everywhere, with quotes in JSON or YAML even if it resembles a number. The Python code below places it in the `version` key of an entry in `container["skills"]`.

```python
from anthropic.lib import files_from_dir

client = anthropic.Anthropic()

new_version = client.skills.versions.create(
    skill_id="skill_01AbCdEfGhIjKlMnOpQrStUv",
    files=files_from_dir("financial_skill"),
)

container = {
    "skills": [
        {
            "type": "custom",
            "skill_id": "skill_01AbCdEfGhIjKlMnOpQrStUv",
            "version": new_version.id,
        }
    ]
}
```